**Two places to try out Claude, as listed in July 2024**

For anyone wanting to experiment with Claude, an expected answer in the Claude Cookbook's Retrieval Augmented Generation guide pointed to two destinations: Anthropic's web Console and claude.ai. API calls were not part of that expected answer. The guide dates from July 2, 2024, and used this question, along with others drawn on the Claude Documentation knowledge base, to test its RAG system.